A denial, a failing built-in or MCP call, and a close by the server all leave the same trace on the event stream of a Claude Managed Agents (beta) session that uses async tools. In each case the call ends up with an error result that the developer's application didn't send. An interrupt is one occasion on which the server closes a call. The developer is responsible for halting the call's work in application code if it shouldn't go on.